**A helper that always writes an error flag**

Picture a function that builds every tool result for the Claude Messages API and always fills in the error flag, `true` on failure and `false` on success. That habit becomes a problem once the application adopts async tools and starts labeling results as running, completed or failed. The label goes in `status`, the flag is `is_error`, and one `tool_result` block may carry only one of them. A `false` flag is no exception. The helper has to omit `is_error` entirely whenever it sets `status`, and `status: "failed"` already means what `is_error: true` means.